**Troubleshooting: `AnthropicBedrock` has no credentials on Vercel Edge Runtime**

*Symptom.* A JavaScript function built on `@anthropic-ai/bedrock-sdk`, the Anthropic SDK for AWS Bedrock, works under Node.js on a developer's machine. After deployment to Vercel Edge Runtime, the client no longer finds AWS credentials. The function creates its client with `new AnthropicBedrock()`.

*Cause.* The argument-free constructor counts on credentials being set up the way the AWS Node SDK recognises, typically in `~/.aws/credentials` or in the `AWS_ACCESS_KEY_ID` and `AWS_SECRET_ACCESS_KEY` environment variables. Vercel Edge Runtime is a supported runtime, but it is a non-Node environment in which the default AWS credential provider chain, the standard mechanism that looks credentials up, isn't available.

*Fix.* Give the client a custom credential resolver through the `providerChainResolver` option:

```js
import { AnthropicBedrock } from '@anthropic-ai/bedrock-sdk';

const customCredentialProvider = async () => {
  return {
    accessKeyId: 'your-aws-access-key-id',
    secretAccessKey: 'your-aws-secret-access-key',
    sessionToken: 'your-aws-session-token',
  };
};

const client = new AnthropicBedrock({
  awsRegion: 'us-east-1',
  providerChainResolver: async () => {
    return customCredentialProvider;
  },
});
```

*What to check.* Two async functions are involved. The outer one, assigned to `providerChainResolver`, returns the credential provider function. The provider follows the `AwsCredentialIdentityProvider` interface and returns the object holding `accessKeyId`, `secretAccessKey` and `sessionToken`. The last of these is optional: include it with temporary credentials, and otherwise it can be left out. The `awsRegion` option names the AWS region, which is `us-east-1` in this example.